Earlier models get special handling when the commerce-agents shopping agent runs on the Claude Agent SDK. Turn close depends on a post-tool-batch hook that ends the turn on its chips; where the CLI is older, a closing line from the model takes its place. Grounding moves to the host, which carries out the reads required by the grounding rules and adds the results to the message, except that the terms rule stays in the prompt. Those reads are run by `run_turn` in `shopping_agent_sdk`.